A developer building a database-query helper on Claude Fable 5.2 wants less thinking on follow-up questions. A colleague suggests borrowing two sentences from the Prompting Claude Opus 5.5 guide that tell the model to treat its earlier answer as done and focus on the new message.

The decision depends on whether the model should keep re-examining earlier answers. Analysts build each new query on the last one, and they want to hear about a wrong join from two turns ago. In that situation, the lines stay out of the Claude Fable 5.2 system prompt: in Anthropic's testing at `high` effort, they made the model far less likely to point out its earlier mistakes.

The same developer also runs a product-name brainstorming chat, where re-examination matters less. There the lines can be considered, but only after testing whether Claude Fable 5.2 still points out its own mistakes with them in place.